**I'm a product manager, and every time I start a new chat with an AI I end up re-explaining my product from the beginning. Someone told me the Craft.io integration for Claude is supposed to carry that context between conversations. Is that right?**

Yes, that matches what Craft.io's listing in the Claude marketplace claims. The listing says the product management platform gives Claude persistent, structured context about your product, made up of three kinds of data: work items, customer feedback and strategic OKRs (objectives and key results). The stated purpose is for Claude to reason about the product "from high-level strategy down to granular execution, across every conversation." That context comes from Claude's direct connection to your Craft.io data.